A developer working through conference exercises at home wants to know where an inventory agent learns to answer questions like "how many tents will move next month?" In StockPilot, Workshop W5 of Code with Claude 2026, that guidance lives in the `forecasting` skill, found in the anthropics/cwc-workshops repository under `agent-decomposition/.claude/skills/forecasting/SKILL.md`. StockPilot is an inventory-management agent for an outdoor-gear retailer. The skill explains how to produce a demand forecast for a SKU and when to hand that work to a subagent instead of computing it directly. Its frontmatter description states when to load it:

```yaml
name: forecasting
description: How to produce a demand forecast for a SKU, and when to delegate that to a subagent vs. compute it yourself. Load this for any task involving "forecast", "how much will we sell", "next month", promos, or seasonal SKUs.
```